**I found `BetaBrowserNavigateResult` next to the base class. Why isn't `BetaBrowserNavigateInput` imported from the same place?**

The types for Claude's browser toolset (beta in the Python and TypeScript SDKs) are split across two modules per language. The base class, result types and context types share the toolset module, while member input types sit with the beta API types.

```python
from anthropic.tools.browser import (
    BetaAbstractBrowserToolset20260801,
    BetaBrowserNavigateResult,
    BetaToolsetCallContext,
)
from anthropic.types.beta import BetaBrowserNavigateInput
```

```typescript
import {
  BetaAbstractBrowserToolset20260801,
  type BetaBrowserNavigateResult,
  type BetaToolsetCallContext
} from "@anthropic-ai/sdk/helpers/beta/toolsets";
import type { BetaBrowserNavigateInput } from "@anthropic-ai/sdk/resources/beta";
```

`BetaBrowserScreenshotInput` and `BetaBrowserLeftClickInput` come from the same module as the navigate input. `BetaScreenshotResult` and `BetaURLContext` come from the same module as the base class.